**Access request: AWS role and tools for our EFS platform application on Amazon Bedrock**

*Requester:* platform engineering. *Assigned to:* cloud administration.

**Purpose.** We serve Claude to our own customers through Amazon Bedrock and plan to offer them Enterprise Frontier Safeguards (EFS), which keeps retained prompts and responses in storage the customer controls. Applying as an EFS platform requires permission from both our Anthropic account team and our AWS account team. Please hold this request until both have given it.

**Item 1: the AWS account.** We need an account for our customers' traffic. Please confirm two things about it: it does not have zero data retention, and it does not have EFS for our own traffic. Platform setup turns off EFS and Enterprise Data Controls for the account, and zero data retention could end along with them.

**Item 2: the role.** The role we use must have permissions that include these two actions:

- `sts:GetWebIdentityToken`
- `sts:TagGetWebIdentityToken`

**Item 3: outbound identity federation.** This setting lets AWS confirm to Anthropic that the account is ours. It has to be on before we start the application. The command is:

```bash
aws iam enable-outbound-web-identity-federation
```

**Item 4: workstation tools.** The operator needs AWS CLI 2.42.0 or later. The `ant` CLI must be signed in to our Anthropic organization as an Organization Admin.

**Done when.** Both account teams have granted permission, the account passes the two checks in item 1, the role carries both `sts` permissions, federation is on, and both CLIs are ready.